# One user's afternoon, as an Inference hooks server sees it

Suppose Devi works at a Claude Enterprise organization, the only kind with access to Inference hooks. Her employer's AI security server receives a frame for each governed request and reads `source.client`, the field that names the kind of app in use. The organization has **Check files** on.

**1:00, desktop app.** Devi uploads a file that a file check covers. The file frame's `source.client` describes the uploading app: `"desktop"`.

**2:15, phone browser.** She continues the conversation on a web page. The prompt frame normally follows the app that sent her latest message, as a tool call frame would, and a browser page reports `"web"` even on a phone.

**3:00, mobile app.** The value may read `"mobile"`, but it can equally be `null` or absent, as it can for any app.

**3:40, remote control.** From her phone she controls a command-line session on her computer. The frame can show the computer's value, `"cli"`.

**5:00, scheduled run.** Scheduled runs and scripts can arrive with `source.client` `null` or missing.

A rule keyed on `"mobile"` could thus have missed all three phone moments. The missing values mean that the app isn't known or fits none of the listed kinds, and the server needs a default policy for them.

The same afternoon might bring a request from Claude Tag. Many of those have a null `actor.id`, and any request with a null `actor.id` has `actor.groups` null or absent. A failed group lookup on Anthropic's side looks identical. This field needs its own default policy, and the server must read the gap as unknown membership, never as an empty list.